**When one message holds a wait answer, a late result and the user's new text, does the order matter?**

Partly. Async tools on the Claude Messages API follow the rule for every `user` message: `tool_result` blocks come before any text. Among the results, any order is allowed, so a late result (the output of a call you earlier marked `running`) can sit before or after the answer to Claude's `wait` call. The results portion of such a message could look like this:

```json
[
  { "type": "tool_result", "tool_use_id": "toolu_02", "content": "A result arrived." },
  { "type": "tool_result", "tool_use_id": "toolu_01", "content": "Job 12 has finished." }
]
```

Swapping those two blocks is fine. The user's text goes after both of them.